A quality assurance lead now receives far more AI-written code each week than her three reviewers can read. She is unsure whether to hire more people or let review standards slip.

Anthropic's 2026 Agentic Coding Trends Report predicts a third route: agentic quality control will become standard. In this forecast, organizations use AI agents to review large-scale AI-generated output, checking code for security vulnerabilities, architectural consistency and quality issues at a volume that would overwhelm human capacity. The report expects human oversight to shift from reviewing everything to reviewing what matters. Teams would build intelligent systems that handle routine verification and escalate novel situations, boundary cases and strategic decisions for human input. According to the report, this is how teams keep both quality and velocity.